**Q: Is Homebrew the only packaged way to get `ant`? My teammate runs Linux and can't follow my setup notes.**

No. The Homebrew formula is the macOS option for the `ant` CLI, the command-line tool that you use, among other things, to sign in to a Claude Console organization as an admin:

```bash
brew install anthropics/tap/ant
```

Your teammate can use the curl install script, which covers macOS, Linux and WSL (Windows Subsystem for Linux):

```bash
curl -fsSL https://platform.claude.com/install/ant.sh | sh
```

Because the curl line also works on a Mac, you could put that single command in your notes for both machines. Either method installs the latest version, which a sign-in with the `org:admin` scope needs.